**Correcting Claude before a task is finished**

A task that drifts off course does not have to run to the end before it is fixed, because the user can step in partway through and redirect it. Claude Cowork supports this by having Claude describe each step as it goes and show its reasoning. Anthropic's product guide presents watching as a choice: the user may observe the Claude Cowork session or leave Claude to work.